`ClaudeError` is the error type of Claude for Foundation Models, the beta Swift package (`ClaudeForFoundationModels`) that serves Claude through Apple's Foundation Models framework on the OS 27 betas. It carries the provider errors that don't map onto the framework's own `LanguageModelError`. An app pattern-matches its cases in `catch` clauses to drive product flows:

```swift
do {
  let response = try await session.respond(to: prompt)
  print(response.content)
} catch ClaudeError.missingCredential {
  // Prompt for an API key.
} catch {
  // Foundation Models errors and transport errors.
}
```

Here `session` is a `LanguageModelSession` created with a `ClaudeLanguageModel`.